"We have ten minutes, so why did this fail sooner?" asks an engineer on a real-estate listing tool. The .NET backend requests property descriptions from Claude in one piece, without streaming, with `MaxTokens = 1024`, and a slow call timed out well before the ten-minute mark.

The default timeout in the Anthropic C# SDK depends on `MaxTokens`, the token limit set on the request. Non-streaming requests time out after 10 minutes by default, but when `MaxTokens` is below 20,000 the timeout is shorter and can go down to 30 seconds. A value of 1024 falls in that range, so the engineer can't count on ten minutes.

To get a known limit, the engineer can set the `Timeout` option explicitly:

```csharp
using System;
using Anthropic;

AnthropicClient client = new() { Timeout = TimeSpan.FromMinutes(10) };
```